During a release crunch, Ahmed, a Max subscriber, chose to continue in Claude Code using API credits. Afterward he saw several credit purchases he hadn't made by hand, and he searched Claude Code for a switch to turn them off without finding one.

Those purchases came from auto-reload, an optional Claude Console feature that adds credits automatically when the API credit balance runs low. It is independent of Claude Code and is managed in the Claude Console account, which is why Claude Code has no control for it.

Ahmed opens the Billing settings in the Console, checks whether auto-reload is enabled, and adjusts it there to avoid automatic credit purchases. Auto-reload applies only when a user has chosen to use API credits, so declining the API credit option in Claude Code keeps him on his plan allocation instead.